An investment committee needs a short, visual summary, while the recommendations behind it rest on detailed analysis. The Claude Cookbook's financial Skills notebook serves both needs in order: a detailed analytics workbook comes first, generated with the Excel skill (`skill_id` `"xlsx"`), and a condensed slide deck follows, generated with the PowerPoint skill (`skill_id` `"pptx"`). This spreadsheet-then-slides sequence is what the notebook calls its Portfolio Analysis Workflow.